**Halfway through a paused Claude turn, I want to switch `service_tier` and adjust `cache_control`. Allowed?**

Yes to both, with one catch on caching. In Resumable Messages (beta, header `resumption-2026-10-08`), the resuming request, which sends the token back to continue the turn, can set a new `service_tier`. It can also change `max_tokens`, `stream`, `thread` and `server_timeout_minutes`, and it can swap the authorization tokens in `mcp_servers`. Changing `cache_control` is permitted as well, except that its top-level value must stay as it was on a thread continue request. If your resuming call continues a thread, leave that top-level setting untouched.